When HIPAA eligibility is a requirement of a workload, each Claude Platform feature's status matters, and automatic server-side summarization of long conversations does not meet it. The status recorded under HIPAA for that capability is "Not eligible". The capability in question is threshold compaction, a Messages API beta triggered by a token threshold, and the endpoint that the status applies to is `/v1/messages` with `context_management`.